How can an app tell a status note from reasoning when both arrive as thinking blocks? With the right display value on the Claude Messages API, it only has to check for text. The notes that a model like Claude Fable 5.2 writes between tool calls, called progress updates, are filled in, while reasoning blocks come back with nothing in them. Showing every non-empty thinking block then never exposes reasoning. The value is `"updates"` in `thinking.display`, a beta enabled by `thinking-display-updates-2026-08-18`.